A Claude model ID always identifies a pinned snapshot. That includes the dateless IDs used from the 4.6 generation on, such as `claude-opus-5-6` for Claude Opus 5.6. A Claude API alias works as a convenience pointer only for models before the 4.6 generation, where it resolves to the dated ID. For Claude Opus 5.6, the alias simply repeats the ID, `claude-opus-5-6`.